**Advertising that an MCP Authorization Server accepts ID-JAGs**

An authorization server for a Model Context Protocol (MCP) server may accept Identity Assertion JWT Authorization Grants (ID-JAGs) from enterprise identity providers, and it announces this through two values in its metadata. The grant type `urn:ietf:params:oauth:grant-type:jwt-bearer` belongs in `grant_types_supported`. The grant profile `urn:ietf:params:oauth:grant-profile:id-jag` belongs in `authorization_grant_profiles_supported`. Adding both is how the server advertises support for Enterprise-Managed Authorization, the extension for centrally managed MCP access.